**Is it true IG Group's marketers use Claude for translation as well as writing?**

It is. IG Group's marketing team uses Claude both to create content and to translate it into various languages, which matters for a global business. Olga Pirog, who leads IG Group's Data and AI transformation team, explained that the company needs an immense amount of content in different languages and that Claude's writing and translation capabilities enabled IG Group to scale globally. Anthropic's case study reports that the marketing teams achieved triple-digit improvements in speed-to-market.